**What the input class of a Java `BetaRunnableTool` determines**

The input class of a `BetaRunnableTool`, the tool type used by the Claude Java SDK's tool runner (beta), is the basis for three derived items: the JSON schema, the tool name and the parsing of input. The name is the class name in snake case, so `GetWeather` below becomes `get_weather`. The SDK also marks the tool with `strict: true`, the setting for strict tool use.

```java
@JsonClassDescription("Get the current weather in a given location")
static class GetWeather {
    @JsonPropertyDescription("The city and state, e.g. San Francisco, CA")
    public String location;
}
```